**Preview and final message don't match in length**

*Occasionally the text I build from `event_delta` events in Claude Managed Agents is shorter than the message that follows. Which one do I trust?*

Trust the buffered `agent.message`. Event deltas (beta) are a best-effort display aid, and under load the server might shed them for an event. You then hold a contiguous prefix of the response and receive no more deltas for that event, while the buffered message still arrives complete. Never treat the accumulated preview as final output. With the Python SDK helper, let the buffered event replace the preview:

```python
case "agent.message":
    preview = accumulate_managed_agents_event(
        previews.pop(event.id, None), event
    )
    text = "".join(block.text for block in preview.content)
```

This branch sits inside a `match event.type` block, and `previews` is your dictionary of snapshots keyed by event ID.